**Q: Claude's answers are the wrong length. Sometimes an essay, sometimes three lines. Fix?**

State the length in your prompt. When you don't, Claude has to guess how much is appropriate, and the guess can miss in either direction. For a shorter response, write something like "Give me a two-paragraph summary" or "Keep this under 100 words." For a longer one, tell Claude directly: "I need a comprehensive analysis—length isn't a concern." You can set the limit in paragraphs, set it in words, or say that there is no limit, so long as the instruction is explicit.